**`io.modelcontextprotocol/skills` capability declaration**

`io.modelcontextprotocol/skills` is the key an MCP server places in the `extensions` field of its capabilities to declare support for serving Agent Skills, following SEP-2133 extension negotiation. SEP-2640 (Skills Extension, created 2026-04-23, Final) gives this example:

```json
{
  "capabilities": {
    "extensions": {
      "io.modelcontextprotocol/skills": {
        "directoryRead": true
      }
    }
  }
}
```

An empty object signals support without optional features. The declaration commits the server to implementing `skills/list` and `skills/get`, and the server MUST declare the `resources` capability as well.